The Claude Academy course "AI Fluency for pK–12 educators" was made with an outside partner, Teach For America. The result of that partnership is a course that helps pK-12 educators build practical AI fluency through the 4D Framework. It is one of the offerings in Claude for K-12, the Claude Academy collection for teachers, coaches, and district teams.